Noor writes add-ons for Anthropic's terminal coding tool. Her add-on has code that approves certain actions, and during a test run some calls are blocked anyway while others are marked. She then opens a server log to read what was answered to a request and finds only field names.

Claude Code 2.1.327 made both changes. The command `claude plugin eval` now keeps its deny rules over a plugin's permission hook, which is the approving code in Noor's plugin. Where a deny rule and the hook disagree, the deny rule holds. The command also flags calls that the hook let through, and those are her marked calls.

The log change concerns MCP servers. Their logs now record the mode, action, and field names of elicitation requests (a server's requests for input) and of hook answers, not their full contents. The values Noor was looking for are no longer recorded there.